**Does "developer" in `workspace:developer` mean a reduced, dev-only level of access?** *I assumed production workloads needed something bigger to match what our workspace API key can do.*

No. On a Workload Identity Federation rule, setting `oauth_scope` to `workspace:developer` matches the access that a workspace API key in the same workspace has. Tokens minted under it can call every non-administrative Claude API endpoint in the rule's workspace:

- Messages, with streaming and token counting.
- Models.
- Managed Agents and their sessions.
- Files.
- Skills.

Keep two boundaries in mind. Access is confined to the rule's workspace, and administrative endpoints are excluded, since the Admin API belongs to the separate `org:admin` scope.